**The plug in lbo-model**

A "plug," in Anthropic's lbo-model skill, is the balancing figure in a leveraged buyout (LBO) model. The skill, which belongs to the model-builder agent plugin of the anthropics/financial-services GitHub repository, says that when two sections must be equal, with Sources = Uses as its example, one item is typically the plug. Claude is told to identify which item plays that role and to calculate it as the difference. The skill lists balancing sections among the patterns that frequently cause issues in LBO models.